A language tutor wants the spoken words shown on screen in her promotional clip, and they have to match what the presenter says. Her first idea is to request captions in the video prompt.

The `quickdesign` skill, which teaches Claude to work with the `quickdesign` media CLI, rules that out. It says never to let the video model burn its own captions via the prompt, because those captions hallucinate. Burned-in captions, meaning text rendered into the picture itself, are added in a separate step after generation:

```
quickdesign video subtitle
```

This command uses a dedicated subtitle endpoint that runs real ASR, or automatic speech recognition, from ElevenLabs and renders accurate karaoke-style captions, according to the skill. The order for the tutor's clip is to generate the video first and run the subtitle command afterward.